A `work_queue_stats` object describes the queue of one self-hosted Claude Managed Agents environment (beta) with four measurements, each matched to a monitoring job. Use `depth` to scale the worker fleet or alert on backlog, `pending` to catch a worker that stalled between claiming and acknowledging, `oldest_queued_at` to see how long the oldest item has waited, and `workers_polling` to alert on liveness.

```json
{
  "type": "work_queue_stats",
  "depth": 0,
  "pending": 0,
  "oldest_queued_at": null,
  "workers_polling": 0
}
```